Over one month, a product manager at a language-learning app faces four requests. The CEO wants last week's signup count, marketing wants to know why conversion fell, sales wants regions compared across quarters, and the board wants a written review. He wonders whether each needs a different tool.

All four fall under the `/analyze` skill in Anthropic's Data Analyst plugin, published in the anthropics/knowledge-work-plugins repository on GitHub. Its description names four occasions for using it: looking up a single metric, investigating what's driving a trend or drop, comparing segments over time, and preparing a formal data report for stakeholders.

He types each request after the same command, `/analyze <natural language question>`. The skill tells Claude to begin by judging how complex the question is, so the signup count is handled as a quick answer and the board review as a formal report.